# Lab note: Claude Opus 4.7 as the outlier in tool use system prompt size

**Background.** Whenever a Claude API request uses the `tools` parameter, the API inserts a special system prompt of its own that makes tool use possible. The developer does not write it, but its tokens are added to the ordinary input and output tokens when the request's total cost is worked out. They are separate from the tokens spent on tool definitions and on `tool_use` and `tool_result` blocks.

**Variables.** Two things set the size of this prompt: the model, and the `tool_choice` setting. The values `auto` (the default, where Claude decides each turn whether to call a tool) and `none` have one count in common. The values `any` and `tool` have a second count in common. All figures assume the request provides at least one tool.

| Model | `auto`, `none` | `any`, `tool` | Gap |
| :--- | :--- | :--- | :--- |
| Claude Opus 4.5 | 496 | 588 | 92 |
| Claude Opus 4.6 | 497 | 589 | 92 |
| Claude Opus 4.7 | 675 | 804 | 129 |
| Claude Opus 4.8 | 290 | 410 | 120 |
| Claude Opus 5 | 286 | 406 | 120 |
| Claude Opus 5.5 | 286 | not listed | n/a |
| Claude Opus 5.6 | 285 | not listed | n/a |

**Observations.**

- Version order does not predict size. Claude Opus 4.7 is higher than both of its neighbors in both columns, and Claude Opus 4.8 needs less than half its `auto` count.
- Where both counts exist, `any` and `tool` always take more tokens than `auto` and `none`.
- Claude Opus 5.5 and Claude Opus 5.6 have a published figure only for `auto` and `none`, so no gap can be computed for them.